`kubectl get` verifies a `runc` (standard container runtime) setup for self-hosted Claude Managed Agents on Kubernetes. First run a session so that a sandbox starts, then list the RuntimeClass and the sandbox pods:

```bash
kubectl get runtimeclass runc
kubectl -n cma get pods -l anthropic.com/role=sandbox \
  -o custom-columns=NAME:.metadata.name,RUNTIME:.spec.runtimeClassName,NODE:.spec.nodeName
```

The first command should report `runc` as the handler. In the second listing, the session's pod should have `runc` in the `RUNTIME` column and one of your sandbox nodes in the `NODE` column.